No built-in API address comes with the provisioning command for MCP tunnels on Claude Platform (research preview). Before `setup init` can attach to or create a tunnel, register a CA and retrieve the tunnel token, the operator has to tell it the Claude API base URL. That required setting travels either in the environment as `API_URL` or on the command line as `--api-url`.

```bash
export API_URL=<claude-api-base-url>
setup init --output dir:/path
```